Shoppers at a furniture store ask about refunds, and the assistant on Claude Sonnet 5.6 reaches for the parcel tracker, whose whole explanation reads "Tracks stuff." The developer is drafting keyword filters to block those calls.

Rewriting the tool's `description` should come first, because an extremely detailed one is the most important factor in tool performance on the Claude API. It should explain what the tool does, when to use it and when not to, what each parameter means and affects, and any caveats or limitations.

A strong `get_stock_price` description shows the pattern. It says that the input must be a valid ticker on a major US exchange like NYSE or NASDAQ, that the output is the latest trade price in USD, that the tool is for questions about a specific stock's current or most recent price, and that nothing else about the stock or company comes back. The tracker needs the same four statements.